The `/loop` command is the Claude Code scheduling alternative on cloud providers. Use it instead of `/schedule` on Amazon Bedrock, Claude Platform on AWS, Google Cloud (Anthropic managed), Google Cloud (Google managed), and Microsoft Foundry. The `/schedule` command is for cloud scheduled tasks, which require a Claude subscription and a claude.ai sign-in, so it cannot be reached from these providers.